**REST habit: I return `201` after my connector's tool saves a file. Any problem with Claude?**

Yes, change it to `200`. An MCP server that supports file transfers for a Claude connector, through the experimental `io.modelcontextprotocol/files` extension, should send each result with HTTP status `200`. Under another status, Claude might read the result as an error, or might not read it at all.

The rule covers every result: the upload request that asks Claude for a file, the result that finishes the upload, a result that returns a download, and a result with `isError: true` that reports a tool failure.